Gathering all operator instructions into one top-level prompt looks like harmless tidying, but it damages a Claude API conversation on a model with preserved thinking. The top-level `system` prompt is meant to stay the same on every request, and when an intermediary moves a later instruction into it, the thinking the conversation already holds becomes invalid. If your library, proxy or gateway meets a message with `role: "system"` in `messages`, leave it where it is.